**Per-round spot-checks in eval hill-climbing**

The spot-checks first performed before the loop starts in `/claude-api hillclimb` (claude-api skill) are repeated on every new round's row. They apply to the status table of per-round results and, when the full viewer `build-report.mjs` is in use, to the Summary tab of `report.html`. Each metric column and each perf column must be present, plausible, and consistent with the change made in that round. These checks come before the user is pointed at the row.